**`service.name` in Agent SDK telemetry**

`service.name` is the OpenTelemetry value that labels which service produced a piece of telemetry. The Claude Code CLI, which the Claude Agent SDK runs as a child process, reports it as `claude-code` by default. Override the name and add resource attributes if you run several agents, or if the SDK runs alongside other services that export to the same collector. Doing so lets you filter by agent in your backend.